**Troubleshooting: workspace problems after setting an EFS policy**

These entries cover the **Policy for new workspaces**, an organization-wide setting used with Enterprise Frontier Safeguards (EFS), a Claude Platform beta. To inspect the current policy, open platform.claude.com/data-controls/retention in the Claude Console, choose **Organization** at the top, and locate **Policy for new workspaces**.

*Symptom: nobody can create a workspace that keeps Sealed Safety Data.*
Sealed Safety Data is the prompts, responses, and model reasoning that Anthropic encrypts in its own format. One cause to check is a policy that requires a bucket or a customer-managed key that the organization hasn't yet provided. Add the bucket, or register the key under **Encryption keys**. Both belong before the policy requirement, not after it. Workspaces can use a bucket once **Test setup** passes.

*Symptom: a request to create or change a workspace is refused.*
Anthropic rejects any such request when it breaks the policy. Compare the requested settings with what the policy demands. It may fix Anthropic Human Review to on or off under **Who reviews flagged cases?**, insist on customer-owned storage or a customer-managed key, or name the exact bucket or key to use.

*Symptom: an older workspace didn't change when the policy was saved.*
This is the expected behavior. Setting a policy leaves existing workspaces as they are, since it applies to new ones. Turn on EFS for the older workspace directly: switch from **Organization** to the workspace at the top of the Data retention page, select the **Enterprise Frontier Safeguards** card, then your storage, then your own key if you want one, and save.